**Quoted, summarized or withheld: how a math check treats retrieved material**

`k12-check-for-understanding` is an agent skill for Claude for Teachers that builds a 1–3 item formative check for a math standard. Its math reference file, `references/math.md` in Anthropic's k12-teacher-skills GitHub repository, gives Claude different rules for different kinds of retrieved material. Some of them concern the meta block, the set of labelled rows that describes the check.

| Material | Treatment the file requires |
|---|---|
| The standard being checked | It is quoted verbatim in the `Standard` row, with its code. |
| Backward-progression standards | The 1–3 most relevant appear in `Prerequisite standards`, each as a code plus a short gist. |
| Problem text, contexts and teacher notes | They are never reproduced verbatim. |
| Curriculum, publisher or research source | It is never named. |

The sharpest contrast lies between the first and third rows. The standard statement retrieved in Step 2 of the skill must keep its exact wording, and paraphrase is ruled out. Retrieved problems, their contexts and the accompanying teacher notes fall under a copyright rule that runs the opposite way and forbids word-for-word copying.

Prerequisite standards sit between those cases, since a brief gist beside each code is what the row calls for. Their codes carry a further condition: they have to match the codes to which the teacher guide routes prerequisite-gap responses, meaning responses that show prior-grade content is not yet secure.

The reference file also states its own terms. It bears two copyright notices dated 2026, one for Anthropic, PBC and one for Learning Commons, and its license line reads `SPDX-License-Identifier: Apache-2.0`.